**On the Claude API I know that my key's type and scope pick the workspace. Does that habit transfer to Claude Models on Google Cloud (Anthropic managed)?**

It doesn't, and the same goes for Claude Platform on AWS. On both platforms the Developer API key types don't apply, so the request itself names its workspace. Claude Models on Google Cloud (Anthropic managed) takes the workspace in the base URL, while Claude Platform on AWS takes it in the `anthropic-workspace-id` header.

A second difference concerns administration. When you call the Admin API endpoints that create, list or archive workspaces on either platform, use that platform's base URL and credentials in place of the ones you would use on the Claude API.